**Design note: where our scheduled deployments are defined, changed and watched**

*Context.* Our team uses Claude Managed Agents and plans several scheduled deployments. We want their definitions reviewed like code, and we want to know where to look once they are live.

*Definition.* Deployments are one of the resource types that `ant apply` creates and updates from files, so each will be declared in the repository. The command is part of the `ant` CLI from version 1.30.0 onward.

*Who invokes the CLI.* The `ant` CLI fits scripts and automated jobs, and developers who work in Claude Code can use it from there too. To keep changes orderly, we separate previewing from applying:

```bash
ant apply --dry-run .   # pull requests: print the plan, change nothing
ant apply --yes .       # default branch, after merge
```

The dry run is for information only. It exits 0 even when the plan is blocked, so reviewers must read the output and cannot rely on the exit code.

*State.* `ant apply` writes `claude-lock.json`, a lockfile holding the ID of each resource it created plus the organization and workspace they live in. The post-merge job commits it to the default branch. Should that commit never arrive, the following run creates the new resources a second time, and scheduled deployments are included in that. If the earlier run also updated a resource, the following run refuses to apply instead.

*Operation.* A scheduled deployment keeps a run history, which is where we will look to see its past runs. It can also be paused, so a temporary halt does not have to mean removing it. Removal is a separate action: we delete the file and pass `--prune`, which removes resources that remain in the lockfile but are no longer declared in any file.